**Q: Test server is http://, not https://. Will Claude Code's sandbox still inject masked credentials?**

Not with default settings. A masked credential is one that sandboxed commands see as a placeholder while the sandbox proxy substitutes the real value on outbound requests, and by default that substitution happens only on TLS-terminated HTTPS. The Boolean `sandbox.credentials.allowPlaintextInject`, which defaults to `false`, extends it to plain HTTP when you set it to `true`:

```json
{
  "sandbox": {
    "credentials": {
      "allowPlaintextInject": true
    }
  }
}
```

This key belongs in user settings (`~/.claude/settings.json`) or managed settings only. Turn it on solely for trusted test networks. Over plain HTTP, the identity of the upstream server is unverified and the credential crosses the network in cleartext.